It is the second week of school, and a new fifth-grade teacher has no quiz results yet. He needs to know how to decide which children get which worksheet and whether the choice is permanent.

The Tier Grouping section of the science teacher plan in Anthropic's `k12-lesson-differentiation` skill answers both questions. It has one bullet per tier, at most 15 words each, giving the placement signal for that tier. One sentence then states the evidence basis. With earlier data it reads "Based on prior CER exit ticket on [PE]", where CER means Claim, Evidence, Reasoning and PE means Performance Expectation. In his case it reads "Default profile applied — no FA data available", FA being formative assessment.

The section ends with the note "Tier assignments are revisable — revisit after the formative check."